Chat and Cowork unified counts in the Claude Enterprise Analytics API can overlap with the chat or Cowork counts. (Chat and Cowork unified brings Cowork's features into claude.ai chat.) A user can appear in both on one day because some activity, such as voice mode, can still be reported under chat or Cowork. Weekly and monthly counts can include a user in both when the window holds activity of both kinds, even on different days. Activity can also split between products on the day a user starts using the experience or the day it is turned off for them, and how it splits is not guaranteed.